**Reading `path couldn't be checked` in `/plugin` and `claude plugin list`**

The Claude Code error for a plugin path the operating system couldn't check has two wordings. The `/plugin` view names the path and the operating system's code:

```text
skills path couldn't be checked: /home/user/my-plugin/skills (ELOOP)
```

The `claude plugin list` command prints the same error differently:

```text
Path not found: /home/user/my-plugin/skills (skills, ELOOP)
```

Both report that Claude Code didn't load what the path names.